A secondary-school media studies teacher is preparing a lesson on how readers can learn where online content comes from, and she wants to tell her class why Claude's output carries hidden labels at all. The answer lies in a public commitment. Anthropic has signed the EU AI Act's Article 50(2) Code of Practice on Transparency of AI-Generated Content, and it signed in two roles: as a provider of generative AI models and as a provider of generative AI systems. To put that commitment into practice, Anthropic is working to include machine-readable marks in content that Claude generates. It gives two reasons. Signals about where content comes from give people useful context about the information they consume, and the marks help Anthropic comply with its legal obligations.